A risk label that is true of every large language model tells a reviewer nothing about one particular deployment. For that reason, writing only "AI hallucination" in an AI impact assessment counts as a weak entry. A stronger, illustrative entry says that the system's model could produce legal citations that look plausible but are wrong, and that support agents currently send them to customers without verifying them. This contrast comes from aia-generation, a skill in the ai-governance-legal plugin of Anthropic's claude-for-legal repository.